Every Monday, a QA analyst at an online music school sorts a pile of complaints about the lesson app's built-in Zoom meetings. The reports run from cryptic error messages to requests about buttons, and she wants a short, fixed set of labels.

The Meeting SDK triage intake in the Zoom plugin, a partner-built Claude plugin in the anthropics/knowledge-work-plugins repository, offers four. Its symptom step says to pick one bucket for a Zoom Meeting SDK problem:

- **signature/auth**, such as "Invalid signature"
- **web environment**, such as "Joining meeting timeout"
- **UI/customization**, such as "remove buttons"
- **media**, such as "no audio/video"

She gives each complaint a single label from this list. Choosing the bucket is the fifth of the intake's six steps, coming after the exact inputs are gathered and before the minimal reproduction and logs.